The correlation table in the fictional card-declines reference in anthropics/oncall-kit includes two causes inside the shop. A spike in the shop's own risk rejections, together with a risk-rule change in the window, usually means the rule is over-matching; the table says to propose a rule rollback and route to @risk-eng. Gateway 5xx errors mixed with declines, together with a checkout deploy in the window, usually mean the shop's own regression presenting as declines, which should be treated as the deploy-rollout class instead.